Claude's voice mode, which speaks Claude's replies aloud, can produce audio that sounds choppy or cuts out. Start with the internet connection, because the feature works best on a stable one. Next, close any other apps that might be consuming significant system resources. Finally, check the battery level: processing voice draws more power than text does, so the device needs enough charge.